**What to send while Claude says it will hold on**

A homework autograder's `run_tests` tool takes 4 minutes. The application has answered the call with `"status": "running"`, and Claude has replied with this block:

```json
{ "type": "tool_use", "id": "toolu_02", "name": "wait", "input": {} }
```

The developer's instinct is to reply "not yet" immediately. With async tools in the Claude API, this block calls the wait tool, which lets Claude wait for a result. The application leaves it unanswered until the tests finish, then sends one `user` message with two results:

```json
{
  "role": "user",
  "content": [
    { "type": "tool_result", "tool_use_id": "toolu_02", "content": "A result arrived." },
    { "type": "tool_result", "tool_use_id": "toolu_01", "content": "227 passed, 1 failed: test_login" }
  ]
}
```

The first block answers `wait`. The second is a late result for the `run_tests` call `toolu_01` and carries the outcome. If the wait tool sets `max_wait_seconds`, the application applies that limit, because the API doesn't enforce it.